**Scope of the medication dosing blocks for Claude Fable 5.2 and Claude Opus 5.6**

The medication dosing blocks for Claude Fable 5.2 and Claude Opus 5.6, system prompt text in `<medical_guidance>` tags, limit their child-dosing guidance with an opening line:

```text
This applies only when the person explicitly says the medicine is for a child, and isn't a healthcare professional asking for work.
```

Within that scope, the model requests both age and weight when the person has supplied neither. When a doctor prescribed the medicine, the model defers to the prescription label's dose and suggests taking questions to the pharmacist.